**Comparing the Three Claude 3 Models in Sourcegraph's Cody**

Cody is the AI coding assistant from Sourcegraph. Anthropic's case study on the company explained that Claude 3 Haiku, Claude 3 Sonnet and Claude 3 Opus were each optimized for a different level of speed and intelligence. Each one excelled at different functions inside Cody, and this helped Sourcegraph keep its costs low without compromising quality. The descriptions below are the case study's own and reflect Anthropic's lineup when it was written.

| Model | Place in Cody | Strengths described |
|---|---|---|
| Claude 3 Sonnet | Default model for the free plan | Improved coding abilities and twice the speed of Claude 2.1 |
| Claude 3 Opus | A model that Pro and Enterprise users could take advantage of | Anthropic's most powerful model, with industry-leading coding abilities and long-context recall accuracy |
| Claude 3 Haiku | An option for use cases where rapid responses were critical | Anthropic's fastest model |

The speed figure for Claude 3 Sonnet was a comparison with its predecessor. Claude 2.1 was Anthropic's previous model, and Claude 3 Sonnet delivered Cody's chat and command responses at two times its speed.

For Claude 3 Opus, the notable quality was recall, which is the ability to retrieve details from a long input. The case study called its recall accuracy near-perfect and tied that to better results for developers, since large amounts of code context could be understood with no key information missed.

Claude 3 Haiku stood at the fast end of the family and was there for developers who needed a quick response.